**Claude Enterprise: what it covers and how it is priced**

Claude Enterprise is the plan that gives an organization access to Claude in chat, Claude Code, Claude Cowork, and Claude Design, as well as inside tools teams already use, including Microsoft 365, Chrome, and Slack. Pricing follows a per-seat, usage-based model. The organization has a consumption pool, and every user draws from that same pool, so heavy use by some members reduces what is available across the organization.